Researchers sometimes struggle to put parts of their own work into words an audience can follow. When getting ready for a talk, those difficult parts are a good place to begin. Naming them in a Claude.ai conversation lets Claude suggest clearer wording and analogies that fit the subject, so that the complex ideas in the study can be explained during the presentation.